When the setup check for Anthropic's computer-use-best-practices demo finds no `ANTHROPIC_API_KEY`, the user adds the key personally rather than handing it to Claude. Claude's part is to create `.env` by copying `.env.example`; the user then pastes the key into that file in their own editor, and Claude waits for their confirmation. Requesting the key in chat and editing `.env` for the user are both ruled out. This procedure is written in the `first-run` skill, which guides new users of the demo in the claude-quickstarts repository.